On Claude Platform, one zero data retention (ZDR) arrangement places a workspace's Sealed Safety Data in storage owned by the customer. The workspace still counts as ZDR while that data lands in the customer's own bucket. The feature that works this way is called Enterprise Frontier Safeguards, abbreviated EFS, and its release status is beta.